Some customers of a project-tracking tool adopt its new features eagerly while others ignore them, and the product manager cannot explain the split with a static slide of customer types. She asks Claude for customer personas. Claude analyzes Intercom conversations, HubSpot deal notes, interview transcripts and survey responses, and finds behavioral segments, meaning groups defined by how they act, that account for the mixed adoption. It then creates an interactive artifact, a clickable explorer she can navigate herself. In it she switches between personas, clicks through each one's journey stages from first contact to daily use, and sees the pain points at every stage alongside actual customer quotes that show where people get stuck and why.